Drawing up the list of certificate authorities (CAs) that belong on a Claude Enterprise MCP tunnel after a token leak, along with any step that names no Owner, is the job of the engineer running the tunnel stack. Revoking the token and holding the tunnel's certificates and tokens up against that list happen in claude.ai under **Organization settings > Tunnels**, on the tunnel's page, and those tasks go to someone in the Owner or Primary Owner role.